**I figured `COMPOSE_FILE` only mattered for the one command that sets up the console on my self-hosted Claude Managed Agents server. Can later commands drop it?**

They can't. From the console step onward, every `docker compose` command needs `COMPOSE_FILE=docker-compose.yml:docker-compose.oidc.yml`, a value that names two Compose files separated by a colon. If your shell doesn't keep variables between commands, as can happen when an agent runs the setup, put it in front of each command:

```bash
COMPOSE_FILE=docker-compose.yml:docker-compose.oidc.yml \
  docker compose logs -f cma-server
```

For an agent, this is in addition to the `env -u ANTHROPIC_BASE_URL -u ANTHROPIC_API_KEY -u ANTHROPIC_AUTH_TOKEN` prefix that keeps shell values away from the server. An agent doing the setup for someone should try the console only if that person asks for it.